Farida's pipeline writes an intermediate file to the temp folder in one sandboxed step, and the next step cannot find it. Her package manager's cache is also gone each time.

Both symptoms come from the experimental MXC backend of the Anthropic Sandbox Runtime (srt) on Windows. Under it, `%TEMP%`, `%TMP%` and `%LOCALAPPDATA%` are per-command scratch. MXC points them at a folder of its own for each command and deletes that folder when the command ends. A file written there is seen neither by the next command nor on the host. Caches kept under `LOCALAPPDATA`, such as those of npm and pip, do not persist between commands for the same reason.

The host's own temp folder is still writable by its full path. Farida can write the intermediate file there, spelling out the path without the variables, or inside an `allowWrite` directory.